To turn auto mode off when running Claude Code through Bedrock, Vertex AI or Foundry, use the `disableAutoMode` setting. A way to disable it matters on those providers because, starting with version 2.1.207 of Claude Code, Anthropic's agentic coding tool, auto mode is offered on them with no opt-in step. Earlier versions made it available there only after opting in through `CLAUDE_CODE_ENABLE_AUTO_MODE`.